**I've always reviewed security evidence and contracts separately. Shouldn't I have Claude do the SOC 2 in one pass and the legal documents in another?**

In Claude Cowork, name them together instead. When a vendor review prompt lists "SOC 2, questionnaire, DPA, and MSA" (the last two being the data processing agreement and master services agreement), Claude cross-reads the security evidence and the contract terms. A control gap and a missing contract clause then show up as one finding rather than in two reviews. Include the phrase "against our risk framework" as well. It points the scoring at the framework document in your working folder, so the vendor's tier and the go/no-go reflect your company's own thresholds for data sensitivity and access.